**An app with no default workspace can't finish a link**

Suppose a developer registers an OAuth app for Linked billing (beta on Claude Platform) and skips the default workspace, the workspace where requests with customers' access tokens run. Linking a customer then breaks at its last step, when the back end exchanges a one-time code for a connection to that customer's organization. The same code remains usable after this failure: it can be sent a second time within its 5 minutes, once a workspace has been chosen. The error that marks this case is `unauthorized_client`.